**Q: Can someone give me a copy-paste curl command to pull our Claude Enterprise spend over time?**

The legacy Claude Enterprise cost report, called Get Cost Over Time, lives at `GET /v1/organizations/analytics/cost_report`. This command calls it:

```bash
curl -G https://api.anthropic.com/v1/organizations/analytics/cost_report \
    -H 'anthropic-version: 2026-10-21' \
    -H "Authorization: Bearer $ANTHROPIC_API_KEY" \
    -d 'starting_at=2026-09-01T00:00:00Z'
```

It returns cost in USD grouped into time buckets. Your organization must be on a Claude Enterprise plan, and the key in `$ANTHROPIC_API_KEY` needs the `read:analytics` scope. If you are starting a new integration, don't build on this path. Call `GET /v1/organizations/analytics/cost` in the Usage and Cost Analytics API instead, since `cost_report` is one of the legacy Claude Enterprise usage and cost reports.